An industry analyst is building a timeline of where advanced security models have been offered to government customers. One row is still blank: in which cloud region could Anthropic's cybersecurity model first be used with ITAR workloads?

The entry is AWS GovCloud (US). According to Anthropic's announcement of November 30, 2026, it is the first region where approved customers can use Claude Mythos with workloads subject to ITAR. Claude Mythos is the model that Anthropic calls its most advanced for cybersecurity, and the version announced was Claude Mythos 5.2, offered through Amazon Bedrock.

Her row needs the condition "approved customers." Access to Claude Mythos 5.2 in AWS GovCloud (US) is limited to organizations verified through Anthropic's Cyber Verification Program that also meet additional eligibility requirements.